The Zoom Chatbot API supports a set of features that the Zoom Team Chat API lacks, as shown in the Zoom Plugin's API Selection Guide. They are rich cards, buttons, forms, dropdowns, slash commands, webhooks, button click handling and form submissions. The Team Chat API, which sends messages as an authenticated user, supports none of these eight, while the Chatbot API, which sends messages as a bot, supports all of them.